An analyst named Gareth is writing an extension that asks a model to sort bug reports. He wants structured replies for his table, a live view of longer summaries, and a record of which model produced each result.

Claude Code 2.1.333 added these for mods, the plugin code that extends Claude Code. `$.model.stream` is a model completion read piece by piece as it is written, so a summary can appear while it is still being produced.

The `$.model.complete` call gained two options: `schema`, for JSON replies, and `thinking`, for extended thinking. Its results now name the model that answered. Gareth uses `schema` for the table rows, adds `thinking` where he wants extended thinking, and copies the model's name from each result.